**Q: Our system stops a payment on its own when the invoice doesn't line up with the order. What kind of control is that, and what else belongs with it?**

It is an automated control, which the audit-support skill in Anthropic's finance plugin defines as a control enforced by IT systems without human intervention. Your case is three-way match automation, where the system blocks payment if the PO (purchase order), receipt and invoice don't match. The skill's other examples are system-enforced approval workflows, duplicate payment detection, credit limit enforcement, automated calculations (depreciation, amortization, interest, tax), system-enforced segregation of duties, input validation (required fields, format checks, range checks) and automated reconciliation matching.